`/explore-data`, a skill in the data plugin of anthropics/knowledge-work-plugins, defines separate checks for string and boolean columns. String columns (dimensions and text) get these:

```
min length, max length, avg length
empty string count
pattern analysis (do values follow a format?)
case consistency (all upper, all lower, mixed?)
leading/trailing whitespace count
```

Boolean columns, which hold true/false flags, get these:

```
true count, false count, null count
true rate
```